A law firm's tooling developer has two things he never wants staff to toggle by hand: whether Claude responds at all in a given place in Slack, and how it treats guests. He had been planning a script that reverts such edits after the fact.

Claude Tag read-only mode blocks those edits up front. While it is on, a manual change in claude.ai or Slack to `enabled` (whether Claude is on) or to `guest_policy` (the guest policy) is refused with no exception, even for an organization owner.

These setting rules reach four places:

- channels
- group direct messages
- workspaces
- the Slack defaults, meaning Claude Tag's **Slack** page in claude.ai

The mode belongs to the Claude Tag API, which is in beta and available only to Claude Enterprise organizations.